**Saving session files before you block internet access in Claude Managed Agents**

Permanent loss of session files is the cost of blocking sandbox internet access on a self-hosted Claude Managed Agents deployment that is already installed on Kubernetes. Completed sessions are affected along with active ones. Suppose an agent wrote a report during a session that ended: that report must be copied out ahead of the change, and sessions still in progress should be allowed to end. The files at risk are those under `/workspace`, and the change that removes them is applying `egress.mode: closed` in `cma-values.yaml` to the existing install.